Tomás administers Claude for a university research institute with several labs. He knows each lab needs different features, but he isn't sure in what order to set things up.

On the Claude Enterprise plan, custom roles work alongside groups, and the typical workflow has three steps. First, create the custom roles, each a set of permissions that grant or restrict capabilities such as chat, web search, or Claude Code. Second, assign those roles to groups. Third, set the members' roles to "Custom."

After the third step, a member's access is governed entirely by the custom roles assigned to their groups. Tomás might create a computational lab role with Claude Code, assign it to that lab's group, and switch the lab's members to "Custom." Skipping the last step leaves the new role without effect on them.